A first-time contributor must write a test tied to a Model Context Protocol proposal and would like to copy the shape of a working one instead of guessing.

The MCP conformance repository already has models. SEP-2484 (created 2026-03-27, Final) formalized a pattern in which a scenario, a TypeScript set of conformance checks, is tagged with the number of the SEP (protocol proposal) it covers. It cited four existing examples:

- `JsonSchema2020_12Scenario` for SEP-1613, in `src/scenarios/server/json-schema-2020-12.ts`
- `ElicitationDefaultsScenario` for SEP-1034, in `src/scenarios/server/elicitation-defaults.ts`
- `ServerSSEPollingScenario` for SEP-1699, in `src/scenarios/server/sse-polling.ts`
- `ElicitationEnumsScenario` for SEP-1330, in `src/scenarios/server/elicitation-enums.ts`

Reading these shows how scenario tagging looks in practice. A contributor unfamiliar with the repository should also start with its CONTRIBUTING guide.